**The Vercel plugin for Claude Code: an overview**

Vercel appears in the Claude plugin marketplace on claude.com under the tagline "Build and deploy web apps and agents." Its listing describes a plugin that lets a developer deploy and manage applications on Vercel directly from Claude Code.

The plugin's purpose is integration. It brings Vercel's deployment platform into the development workflow, so that three kinds of work can be done without leaving the coding environment: releasing an application to production, monitoring logs in real time, and configuring a project.

Each of these three areas has a matching entry among the key features that the marketplace listing names:

1. For releases, the plugin offers production deployments with one command.
2. For monitoring, it offers live log streaming with the `--follow` flag, which the listing presents as a tool for real-time debugging.
3. For configuration, it offers streamlined project setup, and that setup includes environment variable management.

Two pieces of groundwork sit beneath these features. One is authentication with the Vercel CLI, which is Vercel's command-line interface. The other is project linking. According to the listing, the plugin handles both automatically. A developer working in Claude Code can therefore treat deployment, log monitoring and project configuration on Vercel as parts of the same session in which the code is written.